Session resources and the agent's `system` string are the Claude Managed Agents (beta) replacements for two Claude Agent SDK inputs. Files that you upload or mount as session resources stand in for the local paths set by `cwd` and `add_dirs` (`additionalDirectories` in TypeScript). The `system` string stands in for both `system_prompt` (`systemPrompt` in TypeScript) and the `CLAUDE.md` hierarchy. C# and Go spell the field `System`, and Ruby spells it `system_`.